Permission to change or delete something doesn't bring permission to read it on an Enterprise Admin API key for Claude Enterprise. A key that must do both needs the read scope selected too, the way `read:plugins` accompanies `write:plugins`. Only the IP allowlist departs from this rule. Its endpoints are in beta, and reading the list and replacing it are both allowed by `write:ip_allowlist`.